An on-call alert tied to error rates stays quiet when a Claude safety classifier declines requests, since those responses succeed at the HTTP level. A better signal compares two numbers: how many responses had `stop_reason: "refusal"`, and how many answers came from another model that the request fell back to. With 25 of the first and 22 of the second, the difference is 3, and that difference is what to alert on. Tracking refusals as their own count makes this comparison possible.